**`GetVideoPipe()` and `subscribe`**

`GetVideoPipe()` is the user method in the Zoom Video SDK for Windows that returns an `IZoomVideoSDKRawDataPipe*`, the pipe carrying that user's raw video. Calling `subscribe` on the pipe with a resolution and a raw data pipe delegate starts the subscription. The Zoom plugin's Windows Video SDK skill requests 720p and passes a `VideoRenderer`, its example class implementing `IZoomVideoSDKRawDataPipeDelegate`:

```cpp
IZoomVideoSDKRawDataPipe* pipe = user->GetVideoPipe();
VideoRenderer* renderer = new VideoRenderer();
pipe->subscribe(ZoomVideoSDKResolution_720P, renderer);
```